Claude Science has Claude run analysis code in one of two places. The default is the cloud. The alternative is the user's own compute, which means either their computer or a server, lab machine, or cluster that they connect. Unless the user's own compute is used, the code that Claude writes in a chat to analyze data runs in the cloud.